**What text is in the placeholder block when a Claude response gets cut off? I want to string-match it.**

It depends on the thinking `display` value. On models that support progress updates (beta on the Claude API), such as Claude Opus 5.5, a response that stops on `max_tokens`, `model_context_window_exceeded` or `stop_sequence` soon after a tool call or result can end with a stand-in `thinking` block. Its text is:

- With `"updates"` or `"summarized"`: exactly `This part of the response was interrupted before it finished.`
- With `"titles"`: that same sentence followed by a newline.
- With `"omitted"`: empty.

An exact comparison has to allow for the newline under `"titles"`, and `"omitted"` gives you no text to match. With Resumable Messages on, the block doesn't appear.